Engineers at an agricultural drone company have agreed to route all tool traffic through one in-house gateway. Their head of infrastructure wants a single switch that stops Claude API requests from connecting straight to remote tool servers, instead of reviewing every repository.

The feature in question is the MCP connector (beta), which links the Messages API to remote Model Context Protocol servers through `mcp_servers`. An organization admin can disable it in the Claude Console: open the **Capabilities** page and turn off **Allow access to the MCP connector**. The setting starts out on, and a change may need up to an hour to apply, so a request that succeeds ten minutes later doesn't mean the switch failed.

This control exists only on the Claude API, Claude Platform on AWS, and Claude Models on Google Cloud (Anthropic managed). MCP clients that the company runs itself are unaffected.